# Design note: conventions for our Claude Code plugin's eval suite

We test the plugin with `claude plugin eval`, which requires Claude Code v2.1.269 or later. These are the conventions for adding cases.

**Layout.** We follow the structure that `claude plugin eval init` produces, the one meant for new suites. A case directory under `evals/` holds `prompt.md` (case fields in frontmatter, prompt in the body) and a `graders/` folder of `.md` files (type and options in frontmatter, rubric or pattern in the body). We add the optional `case.yaml` only when a case needs `context.*` fields.

**Grouping.** Cases on one theme share a parent directory, and that parent must not be a case. We never group under an existing case, because whatever sits inside a case directory, such as `graders/` or fixture files, belongs to it.

```text
evals/
└── commits/
    ├── rename-function/
    └── fix-typo/
```

**Prompts carry their own inputs.** A run's working directory starts empty. Short inputs go into the prompt, and anything else means setting up the workspace first. We avoid relying on `@path` mentions, since the body reaches Claude verbatim and such mentions don't become attachments. A case in which Claude must read a file grants a tool for it through `allowed_tools` in the `prompt.md` frontmatter.

**One check per grader file.** Each file in `graders/` is a single check applied once the run is over. For an `llm` grader, where a judge model reads a rubric, we state concrete conditions:

```markdown
---
type: llm
---

PASS if <what a correct response contains>.
FAIL if <what a wrong or missing response looks like>.
```

Judge calls are real model calls billed to the account running the suite or counted against its plan.